When code that calls Claude Sonnet 5 moves to Amazon Bedrock, its model string gains a prefix: `anthropic.claude-sonnet-5` on Amazon Bedrock, or `global.anthropic.claude-sonnet-5` on Amazon Bedrock (bedrock-runtime). Claude Platform on AWS is different, since it keeps the unprefixed form. That same unprefixed string, `claude-sonnet-5`, identifies the model on the Claude API, on Microsoft Foundry, and on both variants of Claude Models on Google Cloud (Google managed and Anthropic managed).